**An unfilled struct field goes out as 0**

Debugging flaky automation at a warehouse-software vendor, Ines wants as much of each tool call and its output as a transcript can show. Her Go client has integer fields for the size caps, which she never filled in, so both serialize as `0` and the request returns a 400 `invalid_request_error`.

Those caps are `tool_use_input_max_bytes` and `tool_result_max_bytes`, the truncation parameters of the Claude Compliance API's session transcript endpoints. Each takes a positive byte count or `-1`, which asks for the server maximum. A value such as `0` is invalid. For the largest allowed output, Ines sends:

```text
GET /v1/compliance/apps/sessions/remote/{session_id}/messages?tool_use_input_max_bytes=-1&tool_result_max_bytes=-1
```

That path serves remote sessions, which run in the cloud. The same rule holds for local sessions, run on users' machines, at `GET /v1/compliance/apps/sessions/local/{session_id}/messages`. Note that `-1` means the server's maximum and not an absence of any limit.